**When a Linked billing developer needs Anthropic support to prove a domain**

Progress stops entirely if the Claude Console offers no DNS record to add while a Linked billing app's domain is being proven (Claude Platform OAuth, beta). Text appears where the record would be, for instance a statement that 20 domain names already belong to the organization. Continuing is impossible until that issue is cleared up. For a message shown in place of a record in **Prove your domain**, ask Anthropic support.